`client.messages.create` is the Anthropic Python SDK call that the Claude Cookbook recipe on charts and slide decks (March 3, 2024) uses to send requests to Claude. The recipe installs the SDK with `pip install anthropic`, creates a client with no arguments, and passes three parameters: the model `claude-sonnet-5-5`, a `max_tokens` of 8192, and the list of messages.

```python
from anthropic import Anthropic

client = Anthropic()
messages = [{"role": "user", "content": [{"type": "text", "text": "Hello"}]}]
response = client.messages.create(
    model="claude-sonnet-5-5", max_tokens=8192, messages=messages
)
```

For chart questions, the messages list holds a PDF document block plus a text question.